**Q: What gets stored when I use strict tools on the Claude API? Is the feature eligible for zero data retention?**

Strict tool use, enabled by `strict: true` on a tool definition, has qualified eligibility for zero data retention (ZDR). Your prompts are not stored, and neither are Claude's outputs. The one thing cached is the JSON schema, which is kept for up to 24 hours since its last use. That period is counted from the most recent use of the schema and not from the first.

One further condition applies: there are restrictions for models designated as Covered Models, so check whether the model you call is in that group.